Before its caption-formatting agent can run, a video-subtitling startup has to describe where the agent works and how much network access it gets. The developer wants to know the minimum to send.

In Claude Managed Agents (beta, header `anthropic-beta: managed-agents-2026-04-01`), that description is an environment, which sessions reference through `environment_id`. The CreateEnvironment body has a required `name` string, an optional `description`, a `metadata` key-value object and a `config` object:

```json
{
  "name": "subtitle-workers",
  "description": "Caption formatting jobs",
  "config": {
    "type": "cloud",
    "networking": { "type": "unrestricted" },
    "packages": { }
  },
  "metadata": { "team": "media" }
}
```

Inside `config`, `type` is `cloud` or `self_hosted`, and `packages` is an object. The `networking.type` value is `unrestricted` or `limited`. Networking is a union type, and the SDK types give the shape of each variant. The method is `client.beta.environments.create` in Python and TypeScript, and `client.Beta.Environments.New` in Go.